**Q: Hi! I'm new to this and just embedded a Zoom meeting in our site. Which browsers will let people use a virtual background?**

Plan on desktop browsers other than Safari. The `zoom-meeting-sdk-web` skill, in the partner-built Zoom plugin from the anthropics/knowledge-work-plugins repository, has a browser support matrix for the Zoom Meeting SDK for Web. It lists virtual background as supported on Chrome, Firefox and Edge, and as unsupported on Safari, iOS and Android.

The same skill's troubleshooting table is narrower. For a virtual background that is not working, it says the feature requires SharedArrayBuffer plus Chrome or Edge. SharedArrayBuffer is a browser feature that the skill enables with HTTP headers. The two tables therefore differ on Firefox: the matrix marks it as supported, and the troubleshooting entry names only Chrome and Edge.